The `user_profile.enforcement_action_opened` event marks the moment Anthropic opens an enforcement action, meaning a restriction or ban, on a Claude API user profile. It's part of the organization webhooks beta, and Anthropic doesn't send it, since delivery isn't live. The event also isn't retroactive. You get none for an action that opened before you registered your endpoint, or before Anthropic turned on event delivery for your organization, though the profile still shows that action.